**Kickoff agenda: preparing to link cloud accounts to Anthropic**

*Goal:* settle four questions before anyone clicks **Link account** in Anthropic's Verification Portal, the site that connects an AWS account, Google Cloud project or Azure subscription to an Anthropic organization.

**Item 1. Does anything require a call with our Anthropic account team first?** Go through each candidate account. Any yes means we contact them before linking:
- Does the account already have zero data retention (ZDR) or a data retention exemption?
- Do we offer ZDR to end customers? If so, the plan for separating eligible traffic comes before any link.
- Is the account used by another of our Anthropic organizations, for example the one behind Claude Platform on AWS or Claude Models on Google Cloud (Anthropic managed)?
- Is it an AWS GovCloud (US) account, or the standard account associated with one?

**Item 2. Are our uses mixed?** Staff tooling and the customer-facing product both call Claude. Internal use and customer use belong in separate cloud accounts, so list any account that currently carries both.

**Item 3. Which organization does each link come from?** The purpose decides. A link for a program comes from the organization that has or is applying for that program. A link for sending user profile IDs comes from the organization that creates the profiles. If both purposes apply and two organizations are involved, add the question to the account team call.

**Item 4. Who does the portal work?** The person must be an Admin in the Claude Console, or an Owner or Primary Owner on a Claude Team or Claude Enterprise plan. Confirm that they hold the role in each organization linked to ours in the portal.